Minutes before emailing key instructions to a theater chain, a developer at a ticketing-assistant company asks which parts of the file need editing.

The file is `customer-key-setup.md`, the template for a customer-held encryption key under Enterprise Frontier Safeguards (EFS), in beta on Claude Platform. It needs three edits:

- Replace every `<ORGANIZATION_UUID>` with the UUID of the ticketing company's organization that carries customer traffic.
- Replace every `<USER_PROFILE_ID>` with the theater chain's user profile ID, the ID of its Anthropic-approved profile.
- Add where the theater chain should send the key details.

These two IDs together tie the key to the theater chain's account with the ticketing company. Each placeholder appears more than once: in the ID list near the top and again in the AWS KMS key policy block.